**Reply to a product manager: can Claude Opus 4.8 read our screenshots?**

Hi Dana,

Yes. I checked it live and did not rely on the model table in our wiki, because any static table is a cached snapshot. For a model's limits or features, the current answer comes from Anthropic's Models API, which returns a metadata record per model. You can repeat the check without installing an SDK:

```bash
curl https://api.anthropic.com/v1/models/claude-opus-4-8 \
  -H "x-api-key: $ANTHROPIC_API_KEY" \
  -H "anthropic-version: 2026-10-21"
```

The URL is `https://api.anthropic.com/v1/models/` with the model ID on the end. One header carries the API key, and the other sets the version to `2026-10-21`.

The JSON that comes back has the keys `id`, `display_name`, `max_input_tokens`, `max_tokens` and `capabilities`. Vision is reported inside `capabilities` under the name `image_input`, and for this model the entry reads:

```json
"image_input": {"supported": true}
```

The rest of the record for Claude Opus 4.8 answers your likely next questions:

- The context window is 1,000,000 tokens.
- The maximum output is 128,000 tokens.
- Structured outputs are supported.
- Adaptive thinking is supported, but the `enabled` thinking type is not.
- The supported effort levels include `low` and `max`.

If the backend team wants this check in code, the Python SDK uses the same names as attributes. They would call `client.models.retrieve("claude-opus-4-8")`, confirm that `m.capabilities` is not `None`, and then read `m.capabilities.image_input.supported`.

Regards,
Mateo